**Troubleshooting: Claude never asks to allow my MCP App's embedded site**

**Symptom.** You added a remote MCP server to Claude by URL, and its MCP App view (one rendered instance of the app's UI) declares a website's origin in `frameDomains`. The view opens, but the `<iframe>` doesn't show the site and Claude doesn't ask for permission.

**Expected behavior.** For a custom connector, meaning one added by URL whose address matches no Connectors Directory listing, Claude lists the declared origins and asks the user to allow them, provided embedded sites are available. The site loads only after the user agrees in a conversation.

**Cause 1: the URL path.** A capital letter, `%`, `;`, or `//` in the path stops the connector from counting as custom, and Claude blocks its origins. A path such as `/MyApp/mcp` fails for this reason. Serve the connector at a lower-case path without those characters.

**Cause 2: the URL matches a listing.** Claude then treats the connector as that directory connector. If the listing is a Community listing, the site is blocked, even when it loaded during your earlier tests.

**Cause 3: an old connector.** One that was added many months ago may not count as custom. Remove it and add it again.

**Cause 4: availability.** Embedded sites for custom connectors are offered to a limited set of organizations, and not in every conversation. Where they are unavailable, Claude usually doesn't ask, blocks the origins regardless of what the user allows, and opens the view without the site. User consent can't change this case, so the view needs a fallback.